**I'm building a recipe app on the Claude Agent SDK and was going to just parse the agent's text. How much work could that really be?**

More than it looks. By default the agent sends prose such as "Prep time: 15 minutes | Cook time: 10 minutes". Your code would have to pull out the title, turn "15 minutes" into a number, tell ingredients apart from instructions, and cope with formatting that is inconsistent from one response to the next. The SDK's structured outputs feature removes that parsing: you define the shape with a schema and get typed fields back.

```jsonc
{
  "name": "Chocolate Chip Cookies",
  "prep_time_minutes": 15,
  "cook_time_minutes": 10
}
```

Here `prep_time_minutes` is already a number that your UI can use. If the output fails validation within the retry limit, the SDK returns an error instead.